**The Revolut X plugin can't trade for me, right?**

Right. The Revolut X plugin for Claude, listed in the Claude marketplace, does not place, replace or cancel orders. Its listing puts it this way: "It does not place, replace, or cancel orders." The tool names match that limit. Every listed tool starts with the prefix `revx_get_`, as in `revx_get_balances` and `revx_get_order_book`, and each one only looks up or reads data. The tagline "Manage your crypto portfolio" might suggest trading, but through this plugin Claude can view your orders and cannot submit a new one, swap one out or cancel one.